**Why a 500 KB skill saves for one organization and not another**

In Claude Desktop on third-party (3P), a skill with 500 KB of text can be accepted or refused depending on the organization's model list. A list with a model that allows larger skills, such as Claude Opus 5.5, under a recognized ID permits up to 1 MB of text. Other lists cap each text file at 100 KB and total text at 400 KB. Versions earlier than 18.35363.0 enforce those smaller caps whatever the list contains. These are the size limits of skill scanning, the check for malicious skills, and they apply while scanning is on.